**Q: A colleague told me Mythos models can't be used with the advisor tool on Anthropic-managed Google Cloud at all. We'd really like one for a research pipeline. Is he right?**

He is right about one model only. For the advisor tool, the beta feature in which an executor model consults a higher-intelligence advisor model mid-generation, Claude Models on Google Cloud (Anthropic managed) lists three Mythos versions on the Messages API: Claude Mythos 5.2, Claude Mythos 5.1 and Claude Mythos 5. The one that is missing is Claude Mythos Preview. It appears in the advisor tool's model list for the Claude API, but not in the list for Claude Models on Google Cloud (Anthropic managed), so choose among the three numbered versions on that platform.